One staff member sees that a date cutoff differs and adjusts a figure with some back-of-the-envelope math, while the next reviewer might handle it another way. Nick Cain, a vice president at the Patrick J. McGovern Foundation, gave this example of the individual judgment calls that edge cases forced. It comes from the foundation's former Excel-based process, in which trained staff extracted specific financial metrics, and which preceded the Claude-powered tool Grant Guardian.